Every distinct prefix written speculatively to the Claude prompt cache is a write at roughly 1.25×, so preparing many of them can cost more than the latency gain is worth. A prefix that differs for each user or request offers no common part to cache ahead of time, and one that is short or under the cacheable minimum hardly delays a cold request. These three situations argue against pre-warming with `max_tokens: 0`.